**I check for HTTP 200 on my streamed Claude requests and treat that as success. Isn't that enough to detect failures?**

Not for streams. The Messages API sends the 200 success status the moment a stream starts, before a single piece of text has arrived. If the connection drops halfway through, or an error event comes in later, the status has already been returned and won't reflect it, so an app that looks only at the status misses the interruption. Your code has to catch the errors that an interruption raises. In the Anthropic Python SDK, those are `anthropic.APIError` and `httpx2.TransportError` (`httpx2` installs with SDK version 1.0 and later, while earlier versions use `httpx`).